**Which call gives me the conversation from a single local session in the Claude Compliance API?**

Use "Retrieve local session messages", a GET request that reads one local session's transcript:

```
GET /v1/compliance/apps/sessions/local/{local_session_id}/messages
```

Put the session's ID in the `local_session_id` path parameter, which is a string. The endpoint takes two headers: `anthropic-version`, and `x-api-key`, which is listed as optional. With no other parameters, the turns come back oldest-first, so you read the conversation in the order it happened. Each request covers exactly one session, and the turns arrive in the response's `data` array.